**Q: My launch script runs `claude remote-control --sandbox` and it suddenly exits with an error. I need those sessions sandboxed. What happened?**

Claude Code 2.1.300 (October 14, 2026) removed the `--sandbox` and `--no-sandbox` flags from `claude remote-control`. The flags had no effect, so your script's `--sandbox` wasn't actually doing anything before the update either. Passing either flag now makes the command exit with an error. Drop the flag from your script:

```bash
claude remote-control
```

To sandbox the sessions, set `sandbox.enabled` in your Claude Code settings instead. If another script passes `--no-sandbox`, remove that one too, since it triggers the same error.